**Q: Everyone tells me any serious document Q&A app on the Claude API has to use RAG. Is that true, or can I skip it?**

It depends on your application. Retrieval Augmented Generation (RAG) means chunking documents and sending Claude only the chunks relevant to a question. It is especially valuable in three situations: your documents are very large, you have multiple documents, or you need to optimize for cost and performance.

RAG also involves many technical decisions, such as how to chunk text and how to search for relevant chunks, and it takes more work than including everything in a prompt. Analyze whether the benefits outweigh that complexity in your case. If you skip it, remember that prompt length has a hard limit, and that larger prompts cost more and take longer to process.